**`GET /v1/dreams/{dream_id}` (Get a Dream)**

`GET /v1/dreams/{dream_id}` retrieves one dream by its ID in the Claude API's beta Dreams feature. A dream is an asynchronous job that produces a reorganized version of a memory store from past sessions. The endpoint lets a caller check three things about that job: its status, its output memory store, and its token usage.

```
GET /v1/dreams/{dream_id}
```